**How do I tell the Rust Claude client how long my custom token lasts? My auth server doesn't always report a lifetime.**

The lifetime is optional. In the Anthropic Rust SDK (beta), the async function you give to `credentials()` on `ClientBuilder` returns an `anthropic::credentials::AccessToken`. `AccessToken::new(secret)` creates it from the token's secret, and `.expires_in(lifetime)` attaches a lifetime when you have one. With a `token` response from the `oauth2` crate, both cases look like this:

```rust
let access_token = AccessToken::new(token.access_token().secret());
anyhow::Ok(match token.expires_in() {
    Some(lifetime) => access_token.expires_in(lifetime),
    None => access_token,
})
```

If the server reports no lifetime, the function returns the token as it was created. The client caches the token and refreshes it ahead of expiry or once a 401 response arrives.